**The connector bundled with Create Listing for Etsy is Makebox, right? Where does it point?**

Yes, that's right. The Create Listing for Etsy plugin in the Claude marketplace includes a connector called Makebox, and it connects to `mcp.makebox.ai`. Makebox is the one connector listed among the plugin's contents. Everything else listed as included is a skill, such as `listing-from-photo` for turning a product photo into a draft Etsy listing or `printify-listing` for writing text for a Printify product. For anyone checking which address the plugin's connector uses before adding it to Claude, the address given on the marketplace listing is `mcp.makebox.ai`.